**Choosing a Sonnet or Haiku model under Azure hosting**

Say a support bot fields both trivial and tricky questions, and its developers want a Sonnet or Haiku model that reasons only when a message calls for it. That is adaptive thinking, and on Microsoft Foundry (hosted on Azure) the Messages API provides it on four models from those families: Claude Haiku 5.5, Claude Sonnet 5, Claude Sonnet 5.5, and Claude Sonnet 5.6. One Sonnet version is left off the Azure-hosted set, Claude Sonnet 4.6.